# Launch checklist for a Claude Managed Agents client in TypeScript

A custom tool is a tool that your own process runs when an agent asks for it. Anthropic's reference custom tool loop is the code to start from when real users depend on your client and a call can need approval or take more than 325 seconds. Check these items before shipping it.

**SDK version.** The loop requires `@anthropic-ai/sdk` 1.19.0 or later. Earlier versions have no permission policies on custom tools.

**Client.** The loop works through the beta sessions namespace and raises the retry limit to 10:

```typescript
const sessions = client.withOptions({ maxRetries: 10 }).beta.sessions;
```

It calls four methods: `sessions.events.send(session.id, { events: [event] }, { signal })`, `sessions.events.stream(session.id)`, `sessions.events.list(session.id)` and `sessions.retrieve(session.id)`.

**Order of startup.** Send the `user.message` first, then start the loop. Each time it connects, the loop opens the stream, quits if the retrieved session's status is `"terminated"`, wipes its state and replays the full event history. When the last turn in that history is over, it ends immediately. The stream is opened before the history is listed so that no event is lost between the two.

**Repeatable tools.** A tool that was still running when the process died runs again after a restart, so every tool must be safe to repeat.

**Credentials.** The first processed `user.tool_confirmation` (the allow-or-deny event) decides a call, no matter who sent it. A script with access to an API key, a Claude API access token or a self-hosted worker's cloud credentials can therefore approve its own call. Keep all three away from scripts. Where that is impossible, store the user's answer before sending it, and run a call whose permission is `ask` only when the stored answer allows it.